For a person who wants to use Claude without paying, the option is the free version, open to anyone in a supported location who signs up at claude.ai with an email address. Asking for a lower price on a paid individual plan won't work. One-off discounts and coupons are outside what Anthropic's Support team can issue, and standard discounted pricing doesn't exist for Pro, Max, or Ultra.